**Our team shares project settings, but I don't want my personal Claude Code settings leaking into an agent I'm building with the Claude Agent SDK. Can I load just the shared ones?**

Yes. Name only the sources you want in `settingSources` (TypeScript) or `setting_sources` (Python). Listing `project` alone loads the project's shared settings and skips the user and local settings.

```typescript
const options = {
  settingSources: ["project" as const],
};
```

```python
options = ClaudeAgentOptions(
    setting_sources=["project"],
)
```

Without this option, the agent would load user, project and local settings files, as the Claude Code CLI does. The same mechanism can keep project settings out instead, by leaving `project` off the list. Keep in mind that this list also decides which CLAUDE.md files load.